To measure its Claude workload, a bookkeeping assistant gives the Anthropic Java SDK client a thread pool that counts every task it runs. The totals look too low: neither the receipt-categorizing step nor the live chat handler appears in them.

The pool was supplied as the completion executor, which starts async requests, processes their responses and runs callbacks chained with methods such as `thenApply`. Two kinds of async code never use it.

The first is any future method whose name ends in `Async`. The categorizing step was chained with `thenApplyAsync`, so it runs elsewhere. The second is a handler for an async stream, meaning code that receives a response chunk by chunk. Such handlers run on the `streamHandlerExecutor`, which accounts for the missing chat work.

Chaining the categorizing step with `thenApply` before the call completes brings it onto the counted pool. The chat handler stays on the `streamHandlerExecutor`.